**Q: Any URL will do for the homepage field on a Sign in with Claude app, won't it? It's only cosmetic.**

It matters for publishing. Before you publish an OAuth app for Sign in with Claude (beta), confirm three things about the homepage in the Claude Console:

1. **It's set.** Enter it on the **Appearance** tab or in the **Prove your domain** step of the checklist on the app's page.
2. **The domain is yours.** A shared domain that belongs to a hosting service doesn't qualify.
3. **You can change that domain's DNS records.** Publishing can ask for a record that proves control. The exception is a domain that your organization has already proven.